A field geologist named Tobias starts his mornings at a laptop in the office and spends his afternoons at remote sites with only a phone. He wants to kick off a piece of work with Claude at his desk and look in on its progress later from the road.

Claude Cowork can handle this without Dispatch. According to Anthropic's Claude changelog entry of December 11, 2026, which retired Dispatch in Claude Cowork, Cowork can now run in the cloud. For that reason, Tobias can start tasks and check on them from web, desktop, or mobile. He could begin a task on the desktop side in the morning and review it on his phone in the afternoon, with no Dispatch involved at any step.